A nightly cleanup script at a museum audio-guide authoring company deletes and recreates customer records, so each client's Claude traffic shows up under a new identifier most mornings. The company offers Enterprise Frontier Safeguards (EFS) to those clients, its end customers, and the identifier in question is the ID of a user profile.

For EFS, an end customer's user profile shouldn't change. When a change is needed, it shouldn't happen more than once in any 30-day period for that end customer. The fix is to take profile assignments out of the cleanup, store one lasting mapping from each client to its profile, and read that mapping on every request. Recording the date of each reassignment lets the team block a second change that would fall within 30 days of the previous one.